A freelance copy editor has been added to a publisher's Slack channel as a guest. She types `@Claude` with a question and gets an answer. Later Claude shows a request to use a tool, she clicks approve, and nothing happens.

The publisher runs Claude Tag with **How should Claude work in channels with guests** set to **Channel only**, which takes effect on the **New** Claude Tag version. Under that value, a guest can talk to Claude in two ways: by mentioning `@Claude`, or by replying in a thread Claude is part of. Claude answers in both cases.

A guest can't approve a tool or permission request, so her click granted nothing. Restarting, muting, forking, and stopping the session are also closed to guests. For any of these, the editor has to turn to someone in the channel who isn't a guest.